**Which domains does `claude auth login` touch? I'm signing in to set up a self-hosted environment behind a strict firewall.**

Interactive `claude auth login` in Claude Code signs in through `claude.ai`, `claude.com`, and `platform.claude.com`. For a claude.ai account, the browser you sign in with also loads:

- scripts from `assets-proxy.anthropic.com`
- browser checks from `hcaptcha.com`, `*.hcaptcha.com`, `captcha.claudeusercontent.com`, and `challenges.cloudflare.com`

For self-hosted environments, in public beta on Team and Enterprise plans, this login is used by the guided setup, `doctor`'s signed-in mode, and CI dispatch. It's a host-side flow, so run it from a host whose egress allows these domains instead of opening them for session containers. Single sign-on needs further domains on the browser's machine.